The Quality Control Checklist for Initiation Reports, used by the initiating-coverage skill in Anthropic's anthropics/financial-services repository, sets target ranges for the DOCX report. It should run 30-50 pages and 10,000-15,000 words, with 25-35 embedded charts and 12-20 comprehensive tables. Every chart must be an actual PNG/JPG image file, not a text description. Charts and tables are interspersed throughout the document, not grouped at the end. For short drafts the instruction is: "If under 30 pages: STOP and add more content".